**Q: The Google Sheets Skills - Automations.app plugin has a "Verified" label in the Claude marketplace. That means Anthropic built it, right?**

No, the plugin is made by Automations.app. "Verified" is the developer tier shown on its Claude marketplace listing, and the marketplace explains it this way: "Verified plugins come from developers whose identity Anthropic has verified." So the label on Google Sheets Skills - Automations.app tells you that Anthropic has confirmed the identity of the developer behind it. The statement concerns who the developer is; authorship of the plugin's 12 Google Sheets skills is credited to Automations.app.